A custom `instructions` string given to Claude API compaction takes the place of the default summarization prompt; it is not appended to it. Compaction is the server-side edit that summarizes a conversation and continues from there. Since the default prompt is gone once a custom string is supplied, the string has to be written so that the summary keeps the task-critical state the default would have kept.